Marta runs IT for an architecture firm and is moving its Claude Desktop fleet from an MDM profile to central management. Her plan was to have each architect save old chats by hand before the switch, so nothing would vanish from the sidebar.

The Enterprise Admin Console handles this with automatic import. When it is on, the Claude Desktop app copies each user's earlier work on that same device so it shows up under the organization, and users see no prompt asking whether to proceed. The copy happens once per device, the next time the app starts after the user signs in to the organization, so Marta should finish the configuration first. A device that already migrated into a different admin console organization, such as a test one, doesn't migrate again.